**Ports and Paths in an MCP Tunnel Deployment**

Four port numbers appear in a test deployment of MCP tunnels (a Claude Platform research preview) on Docker Compose, and each marks a different connection.

Ports 443 and 7844 are outbound. The host must reach `api.anthropic.com` on 443 TCP and the tunnel edge on 7844, over TCP as well as UDP.

Port 8080 joins two containers. The `cloudflared` service reads `TUNNEL_TOKEN` from its environment and points at a localhost address:

```yaml
cloudflared:
  command: tunnel --no-autoupdate run --url http://localhost:8080
  environment:
    - TUNNEL_TOKEN
  network_mode: "service:mcp-proxy"
```

The last line puts `cloudflared` in the network namespace of `mcp-proxy`, which is why `localhost:8080` reaches the proxy. The proxy itself reads its settings from `/etc/mcp-gateway/config.yaml`, supplied by one of its two read-only mounts:

```yaml
volumes:
  - ./config/mcp-proxy.yaml:/etc/mcp-gateway/config.yaml:ro
  - ./data:/data:ro
```

Port 9000 belongs to the optional sample MCP server. Every deployment needs at least one running MCP server that the host can reach at the addresses under `routes`, and this Python file, `mcp-tunnel/hello_server.py`, fills the role during testing:

```python
from mcp.server import MCPServer

mcp = MCPServer("hello-server")


@mcp.tool()
def hello(name: str = "world") -> str:
    """Say hello to someone."""
    return f"Hello, {name}!"


if __name__ == "__main__":
    mcp.run(transport="streamable-http", host="0.0.0.0", port=9000, stateless_http=True)
```

A compose service named `hello-mcp` runs it on `python:3.13-slim` from `working_dir: /app`, using `sh -c "pip install --quiet mcp && python hello_server.py"`. The route `echo: http://hello-mcp:9000` in the proxy configuration targets that service. Apart from these connections, the host needs Docker and Docker Compose installed.